# Worked example: a water tracker in Claude for iOS

Priya has an iPhone with iOS 26.4, the latest Claude app, and a Max plan. Custom widgets are in beta on Pro, Max, and Ultra, so her plan qualifies. What she wants is different from the Claude widget that starts a new chat, dictation, or a photo.

She opens an ordinary chat, because an incognito chat can't make a widget, and writes, "Make me a water tracker widget." A template from Settings > Widgets would have been another starting point.

Once it is on her Home Screen, she touches and holds the widget and taps another size. The same gesture offers "Edit Widget" for showing a different widget. Her text size is above the default, so the widget's text gets larger where it has room. At an accessibility text size, a large widget would show less content in larger text.

To raise her target, she returns to the chat where she made the widget and types, "Set the goal to 10." She could instead open the widget in Artifacts and type in the box at the bottom, which starts a new chat. The new version installs by itself, as versions usually do.

Next she wants a shortcut for logging a glass. In Control Center she taps "+," then "Add a Control," picks "Widget action" under Claude, and chooses the tracker. That control also works with the Action button or as a Lock Screen button. Had the tracker lacked a control, she could have asked Claude to add one.

Her brother asks for a copy. Widgets can't be shared in the app or on the web, and a copied link opens only for Priya. He can ask Claude for his own widget.